**I've been treating `default` and `slack_default` as the same thing when I parse Claude Tag setting sources. They're aliases, right?**

They are two different source types. Both can appear in the `sources` object of a Slack channel in the beta Claude Tag API, which reports the settings level behind each setting's value.

A source of `type: "default"` (`BetaClaudeTagDefaultSettingSource`) means that no settings level sets a value at all, so the built-in default applies. A source of `type: "slack_default"` (`BetaClaudeTagSlackDefaultSettingSource`) means that your organization's own Slack defaults supply the value.

Merging the two hides whether the value is one from your organization or the built-in one. Handle them as separate cases: `slack_default` points at the organization's Slack defaults, and `default` tells you that nothing was set at any level.